**I'm scrolling through the list of controls and I assumed there'd be separate Claude entries, like a "Claude Lock Screen" one and a "Claude Action button" one. What name should I actually look for?**

Look for "Open Claude." That name is the same whether you are setting up Claude for iOS on the Lock Screen, in the Control Center, or on the Action button, so you don't need a different name for each location. In all three setups, you reach a list, scroll until you find "Open Claude," and select it.

These three shortcuts for Claude for iOS are available on iOS 18 and above.